**Project roles in Claude Security**

Claude Security is a capability built into Claude.ai that watches codebases for security vulnerabilities, tracks each finding until it is fixed, and suggests patches for review. It is a beta feature for Claude Enterprise accounts. Work is organized into Projects. A Project holds up to eight repositories and serves as the unit of access control and billing, so the question of who sees which findings is answered Project by Project.

To bring particular teammates into a Project, click **Share** inside that Project and assign each member a role. Three roles exist.

| Role | What it is for |
|---|---|
| Full | Managing the Project's findings, its settings, and who has access |
| Triage | Viewing findings, updating their status, and starting fixes |
| View | Staying informed about the Project |

Full is the role for someone who runs the Project. It covers the findings themselves, the configuration, and the list of people with access. Members with Full can also edit the threat model and the documents on the Project's Resources tab.

Triage fits the people who work through the findings. A finding is a reported vulnerability with its type, severity, affected file and line, and description. A member with Triage can read it, change its status, and begin a fix.

View suits a member who has no task in the Project other than keeping up with it.

Naming individual members is one of two ways to share. A Claude Security Project can also be shared with the whole organization.